The chart legend in a logistics team's eval report shows two entries that are cut off partway, and nobody can tell which line tracks pickup addresses and which tracks drop-off addresses. Their metric names are `address_extraction_pickup` and `address_extraction_dropoff`.

This is how the legend in Claude's hillclimb eval report behaves: its width is limited, and long names are truncated with an ellipsis. In the hillclimb/v2 `state.json`, each `Metric` (one graded quality) has an optional `label`, and when it is omitted the `id` is used in its place. Giving each metric a label of 14 characters or fewer fixes the display, while the `id` stays unchanged as the key in `scores{}`.

```json
"metrics": [
  { "id": "address_extraction_pickup", "label": "Pickup addr", "kind": "binary" },
  { "id": "address_extraction_dropoff", "label": "Dropoff addr", "kind": "binary" }
]
```